**`WorkspaceRole`**

`WorkspaceRole` is the type in the Claude platform's Workspaces API that enumerates workspace roles. It has five values, each a string that begins with the prefix `workspace_`:

- `"workspace_admin"`
- `"workspace_billing"`
- `"workspace_developer"`
- `"workspace_restricted_developer"`
- `"workspace_user"`

Two of the five are developer roles, one plain and one restricted. The remaining three are the admin, billing and user roles.